**Q: Have two `ant` CLI profiles, `default` and `other-ws`. Want one command against `other-ws` without switching and switching back. How?**

Name the profile on that command alone, either with the flag or with an inline environment variable:

```bash
ant --profile other-ws models list
ANTHROPIC_PROFILE=other-ws ant models list
```

Both lines use `other-ws` for one run. The active profile, which commands use when they name none, stays the same, so later commands keep using `default`.

The two forms differ if `ANTHROPIC_API_KEY` or `ANTHROPIC_AUTH_TOKEN` is set. Those variables take precedence over `ANTHROPIC_PROFILE`, while in the latest version of `ant`, API requests with `--profile` ignore them unless you pipe a key or token to the command.